**Q: If I just type `/ip-legal:portfolio` with nothing after it, I get the upcoming deadlines report, right? About three months out?**

Yes. With no arguments, the portfolio skill in the ip-legal plugin of claude-for-legal behaves as if you had passed `--report`, and it shows deadlines falling in the next 90 days. They are grouped by urgency into five buckets: lapsed/grace, due within window, upcoming, agent-managed and unknown.

To look further ahead or closer in, add `--days`. Typical windows are 30, 60, 90 or 180 days:

```
/ip-legal:portfolio --report --days 180
```

The skill tells Claude to put the work-product header, as set out under CLAUDE.md → Outputs, at the top of the report and to end it with the caveat that computed deadlines need verifying.